A contractor is porting a fitness studio's live-class app from WinForms to WPF. The old frame handler relied on `InvokeRequired`, and she asks what the WPF version of that thread check should look like.

The Zoom plugin's Video SDK Windows guide, found in Anthropic's knowledge-work-plugins repository as a partner-built plugin, uses the `Dispatcher` for WPF. The handler for the C++/CLI wrapper's `VideoFrameReceived` event calls `Dispatcher.CheckAccess()`. A false result sends the update through `Dispatcher.BeginInvoke`, and a true result lets it set the image source at once:

```csharp
wrapper.VideoFrameReceived += (sender, e) => {
    if (!Dispatcher.CheckAccess()) {
        Dispatcher.BeginInvoke(new Action(() => image.Source = e.Frame));
    } else {
        image.Source = e.Frame;
    }
};
```

The condition is negated here, unlike the WinForms check. The step is needed because the native callback fires the event on a background thread, and the consumer must move the work to the UI thread.